# Design Checklist for create-viz Charts

The create-viz skill in the Data Analyst plugin of Anthropic's knowledge-work-plugins repository sets design rules for the charts it produces with Python. The questions below restate those rules for checking a finished chart.

**Color**
- Is the palette consistent and colorblind-friendly?
- Does each color carry meaning, rather than serving as decoration?
- Is the key data point or trend highlighted in a contrasting color?
- Is less important reference data greyed out?

**Title, labels and layout**
- Does the title state the insight instead of only the metric? The skill's example prefers "Revenue grew 23% YoY" to "Revenue by Month".
- Are the axis labels readable, and not rotated 90 degrees if that can be avoided?
- Is the legend placed where it does not obscure data?
- Are categories sorted by value rather than alphabetically, unless they have a natural order?

**Number formats**
- Do percentages read like '45.2%' and not '0.452'?
- Does currency read like '$1.2M' and not '1200000'?
- Do large numbers read like '2.3K' or '1.5M' and not '2300' or '1500000'?

**Accuracy**
- On a bar chart, does the y-axis start at zero?
- Is the chart free of misleading axis breaks that lack clear notation?
- Do panels being compared use consistent scales?
- Is the precision appropriate? The skill warns against showing 10 decimal places.